A backend engineer at a print shop runs a Model Context Protocol (MCP) server whose layout tool works in the background. Halfway through a job, the tool must ask which paper size to use, and he was about to put the question in a free-text status message.

The persistent workflow of Multi Round-Trip Requests (MCP proposal SEP-2322, Final, created 2026-02-03) handles this with Tasks, which suit work that keeps state on the server. His server MAY answer `tasks/get`, the status poll, by reporting the state `input_required`, and it can pause processing there. While the task is in that state, the server MUST put an `inputRequests` field in its `tasks/result` response. The paper-size question goes in that map, for example as an entry whose method is `elicitation/create`.

SEP-2322 is kept as a historical record, and the current MCP specification holds the authoritative requirements.